**Can the model catch itself before quitting too soon?**

*Autonomous Claude Fable 5 job, long sessions. Now and then the output closes with "let me know when you want me to proceed" and the work is unfinished.*

Ask it to inspect its own closing paragraph. Claude Fable 5 occasionally stops early deep into a long session, and a system reminder can have it look for five signs of unfinished work: a plan, an analysis, a question, a list of next steps, or a promise.

```text
Before ending your turn, check your last paragraph. If it is a plan, an analysis, a question, a list of next steps, or a promise about work you have not done ("I'll…", "let me know when…"), do that work now with tool calls. End your turn only when the task is complete or you are blocked on input only the user can provide.
```

That leaves two legitimate exits: completion, or a block only the user can clear.